Leila, working on a library catalog assistant, needs a second provider block for organization-level Claude API resources. She copies her existing block, `workspace_id` line included, and adds an alias.

That copied line has to go. In Anthropic's Terraform provider, the aliased block that manages organization resources alongside Managed Agents resources can't set `workspace_id`. Its `profile` argument names the organization-level profile, a saved login that an organization admin creates with `ant auth login --profile admin --scope org:admin`:

```hcl
provider "anthropic" {
  alias           = "admin"
  organization_id = var.organization_id
  profile         = "admin"
}
```

Each organization resource or data source then selects it with `provider = anthropic.admin`. The admin login makes `admin` the active profile, so Leila runs `ant profile activate default` to put her unaliased block back on a workspace login.